A student named Wen is wiring up a first project in which Claude answers questions about her GitHub account. She has one laptop and assumes that she must rent a second machine and set up networking before the tool-providing program can talk to her application.

MCP does not require that. The most common MCP setup runs both parts on the same machine: the MCP client, which sits inside her application's server and handles protocol details, and the MCP server, which provides the tools. On one machine, the two communicate through standard input/output, with messages flowing both ways. Wen can run a GitHub MCP server locally and have her MCP client talk to it that way. MCP also allows connections over HTTP, WebSockets and other network protocols, but the local arrangement is the usual one.